**Is server-side fallback generally available, and which Claude models can use it?**

*I want the API to retry refused requests on another model. Can I ship this today?*

Server-side fallback, in which the API retries a refused request on another model, is in beta. It is offered on the Claude API and, also in beta, on Claude Models on Google Cloud (Anthropic managed). You configure it with the `fallbacks` request field and send the beta header value `server-side-fallback-2026-07-01`.

These models support it:

- `claude-fable-5-2`
- `claude-mythos-5-2`
- `claude-fable-5-1`
- `claude-mythos-5-1`
- `claude-fable-5`
- `claude-opus-5-6`
- `claude-opus-5-5`
- `claude-opus-5`
- `claude-sonnet-5-6`
- `claude-sonnet-5-5`